Setting up Computer Use on Claude Platform in its toolset form means dealing with configs, with the member tools of the set, and with batch actions. Code that handles results has one more detail to respect, since those results carry a `toolset_name`. The identifier of the toolset that works this way is `computer_toolset_20260801`.